**SRE / Incident Response Agent (agent-sdk-workshop)**

The SRE / Incident Response Agent is one of the breakout exercises in Anthropic's `agent-sdk-workshop` repository, kept in the `02-breakouts/sre-agent` directory. Participants build an on-call assistant with three jobs: investigating production alerts, correlating metrics with deploys, and walking through runbooks, which are written procedures for handling an incident. Together these jobs automate the first five minutes of incident response. The exercise works on mock data.